Analysts using Lena's research assistant click last Tuesday's conversation in the sidebar and expect to see it in the main pane. She assumed this meant starting the agent again or writing her own parser for the saved files.

Neither is needed. The Claude Agent SDK writes each conversation to a JSONL transcript on disk, and the Python function `get_session_messages()` (from `claude-agent-sdk` v0.1.51) rebuilds the message chain from that transcript. It hands back the user and assistant turns in order, ready to render. Since the call is a pure file read, it works while the agent isn't running.

```python
from claude_agent_sdk import get_session_messages

PROJECT_DIR = "/path/to/project"  # the cwd of the original query()

def on_session_click(session_id: str):
    messages = get_session_messages(session_id, directory=PROJECT_DIR)
    for m in messages:
        print(m.type, m.message)
    return messages
```